An empty result calls for an explanation, not an invented call list. If a business owner asks to prioritize leads and none match the HubSpot filter, Claude is told to say why and to offer a check of which lifecycle stages are in use. Fabricating leads is ruled out. This handling of zero matches is one of the approval gates in `lead-triage`, a skill in Anthropic's Small Business plugin.